Discovering which LogRocket resources are available and asking a broad question in natural language are separate tasks when Claude Code works with LogRocket data, and separate tools cover them. Resource discovery falls to `list_organizations` and `list_projects`, while wide natural language queries go to `use_logrocket`. All three belong to the LogRocket plugin for Claude Code.